**Is there a tunnel ID field or flag in the Messages API body for private MCP servers?**

No tunnel field is involved. With MCP tunnels on Claude Platform, a research preview feature that connects a workspace to private Model Context Protocol servers, you list the server in the `mcp_servers` array just as you would any remote MCP server. The body and the `anthropic-beta` header keep the standard MCP connector format. Only `url` reflects the tunnel, and its host has the form `<subdomain>.<your-tunnel-domain>`. In Python, an entry looks like this:

```python
mcp_servers=[
    {
        "type": "url",
        "url": "https://echo.YOUR_TUNNEL_DOMAIN_HERE/mcp",
        "name": "echo",
    }
]
```

Here `echo` is the subdomain that your proxy routes to that server. Send the request in the workspace where the tunnel was created.